An engineering lead has three requests on her board: a Windows desktop client in C#, a Linux desktop client, and a bot with no window that runs on a server. Each needs Zoom's native C++ SDKs, and she wants to know how each should connect to them. The "SDK Wrappers and GUI Integration" guide in the Zoom plugin, part of Anthropic's knowledge-work-plugins repository, maps platforms to approaches:

- Windows: a C++/CLI wrapper exposed to C#, for WPF, WinForms and .NET apps.
- Linux: native C++, for Qt and GTK desktop apps.
- Linux: direct C++, for headless bots and server-side use.

The reason for the split is that the native Zoom SDKs are written in C++, so other languages and GUI frameworks need wrappers or direct integration. On her board, the Windows client gets the C++/CLI wrapper, while both Linux projects are written in C++.